The `code` key in a Claude apps gateway policy holds Claude Code settings. Apart from some provider and model variables, those settings apply in Claude Desktop's Code tab when four conditions all hold:

1. The policy also has a `desktop` key; an empty `desktop: {}` counts.
2. Claude Desktop is version 2.9939.2 or later.
3. The Claude Code managed settings on the machine running the session name this gateway. Over SSH, that machine is the remote host.
4. That machine reaches the gateway over HTTPS on a private network.